**`truncate_to_last_compaction`**

`truncate_to_last_compaction` is Anthropic's example function, published May 13, 2026, for mirroring the Claude API's server-side compaction (beta) on the client. It looks in the response's `context_management["applied_edits"]` for the entry whose `type` is `"compact"`, reads that entry's `message_index_after_compaction`, and returns the local messages from that index onward. If no compaction occurred, it returns the messages unchanged.

```python
def truncate_to_last_compaction(messages, response):
    """If the server compacted on this turn, drop pre-compaction messages
    locally so the next turn's cache prefix matches what the server sees."""
    context_mgmt = getattr(response, "context_management", None)
    if not context_mgmt or not context_mgmt.get("applied_edits"):
        return messages

    compaction = next(
        (e for e in context_mgmt["applied_edits"] if e["type"] == "compact"),
        None,
    )
    if compaction is None:
        return messages

    keep_from = compaction["message_index_after_compaction"]
    return messages[keep_from:]
```